Every deploy of a grocery chain's shelf-label writer builds a fresh container and installs whatever package versions are newest. The service calls Claude Opus 4.6 on Amazon Bedrock's `bedrock-runtime` endpoint through an Anthropic SDK, and the developer wonders whether unpinned installs are safe.

They aren't for this model. The latest Anthropic SDK sends API version `2026-10-21` by default, which Claude models numbered 4.6 or lower don't support on Bedrock, and such requests can return a 400 error. The developer should keep the SDK on the version in use today, or install the last major version before API version `2026-10-21`. The pin belongs where the SDK is installed, here the container build, so that a later install doesn't upgrade it. For Python, this install command stays on that earlier major version:

```bash
pip install -U "anthropic[bedrock]<2"
```